**What changes between Opus 5.6 and Fable 5.2**

A structural-analysis startup assumes that the more expensive model must also know more recent material. Its developer is about to move a report reviewer from Claude Opus 5.6 to Claude Fable 5.2 on that assumption.

The specifications say otherwise:

| | Claude Opus 5.6 | Claude Fable 5.2 |
| :---- | :---- | :---- |
| Price / MTok (input / output) | $4 / $20 | $8 / $40 |
| Default effort (Claude API) | `medium` | `high` |
| Reliable knowledge cutoff | Oct 2026 | Jun 2026 |

Claude Fable 5.2 costs twice as much per token, and its reliable knowledge cutoff is four months earlier. It also starts from a higher effort level, the setting that steers how much the model thinks. The move would buy no extra room: both models have 1M tokens of context and 128K max output, moderate latency, and always-on adaptive thinking. If recency is the goal, Claude Opus 5.6 has the later cutoff.